**`events/subscribe` is idempotent**

`events/subscribe`, the webhook registration method in SEP-3415 (Model Context Protocol Events extension, created 2026-10-05, Final), is idempotent within the caller's subscription scope. When a subscription with the same scoped key already exists, the server resets its TTL (time to live) and updates the mutable fields in place. When the subscription has expired, or the server restarted and lost it, the server creates a fresh subscription using the cursor the client supplied.